The chief operating officer of a mid-sized manufacturer doesn't want to switch on every AI feature for everyone at once. She would like finance and HR to start with some tools, developers to start with others, and access to widen as people settle in.

Claude Desktop on AWS, Google Cloud, and Microsoft Foundry supports a staged rollout like this. As of Anthropic's June 22, 2026 announcement, chat, Claude Cowork, and Claude Code each have their own policy key, a separate setting that lets admins decide who gets what, and when. Anthropic's example matches her plan: give non-technical teams chat and Claude Cowork, give engineering Claude Code, then broaden access as teams adopt each surface.

Access can differ by team, but the organization's hard-deny rules apply across every tab.